`client.beta.vaults.credentials` is where the Anthropic TypeScript SDK nests credentials under beta Managed Agents vaults. Its `create` method takes `vaultID` first, calls `POST /v1/vaults/{vault_id}/credentials`, and returns `BetaManagedAgentsCredential`. Its `list` method also takes `vaultID` first, sends GET to the same path, and returns `BetaManagedAgentsCredentialsPageCursor`.

```
client.beta.vaults.credentials.create(vaultID, { ...params }) -> BetaManagedAgentsCredential
client.beta.vaults.credentials.list(vaultID, { ...params }) -> BetaManagedAgentsCredentialsPageCursor
```